**Who can create a Console Admin API key or get an `org:admin` token?**

Suppose a member of a Claude Console organization wants to script onboarding with the Admin API and needs either a Console Admin API key or an access token scoped to `org:admin`. Both paths depend on the same permission. Creating that key requires the organization-level `admin` role, and so does signing in with that scope. Being able to manage ordinary API keys as a `developer` is not enough, so the person has to be an organization admin first.